**I've never built a form through a chatbot before. With the Ninout connector, how much of the design can I really work out by talking to Claude, and is it only for surveys?**

The Ninout connector lets you design four parts of a form interactively in chat with Claude: its structure, its questions, the choices offered as answers, and its branching logic. After the design is settled, you can create the form and publish it from the same conversation. Surveys are only one use. The connector's marketplace listing describes a wide range of use cases, "from surveys to inquiry forms." You will need an account for Ask One, CREATIVE SURVEY, or Fan Fan Fan, plus a contract for the Ninout MCP option.